**Which add-on fits the need in Claude Desktop for Claude for Government**

To have Claude handle a single task in your own way, without explaining it again each time, you want something configured once and reused: a skill. To let Claude get at a service outside the app, such as Microsoft 365, the feature is a connector. Skills and commands bundled together in one package make up a plugin. These names apply in Claude Desktop connected to Claude for Government.